A math homework helper's eval score falls sharply after a small prompt edit. The developer is about to revert the edit, then remembers that the run seemed unusually slow that afternoon.

The place to check is `errors.jsonl`. In the `/claude-api hillclimb` workflow, which improves a Claude-powered app by rerunning a fixed eval after each change, that file records each round's infrastructure health: retries, timeouts and served-model mismatches.

Compare the round's error profile with the baseline's, meaning the starting round. A round whose profile differs grossly from baseline's is void-and-rerun, not a comparable data point. If the homework helper's `errors.jsonl` shows a pile of timeouts that the baseline never had, the score should not be used to judge the edit. The developer voids the round and runs it again before deciding whether to keep the change.